**`jwt.sign` in the Zoom plugin's Cobrowse examples**

`jwt.sign` creates the token in the JavaScript examples of the partner-built Zoom plugin's Cobrowse SDK authorization reference. It takes the payload, the SDK Secret that signs the token, and the HS256 algorithm option. The SDK Key goes inside the payload as `app_key`. An agent token has the same claims as the customer token below, with `role_type: 2` in place of `role_type: 1`.

```javascript
const customerPayload = {
  user_id: "customer_123",
  app_key: "YOUR_SDK_KEY",
  role_type: 1,
  user_name: "John Customer",
  iat: Math.floor(Date.now() / 1000),
  exp: Math.floor(Date.now() / 1000) + 3600
};

const token = jwt.sign(customerPayload, SDK_SECRET, { algorithm: 'HS256' });
```